**Q: Every blog and conference this year is about the same trend, so I assume it's already hitting our customers. Would the competitive-brief skill just treat it as urgent?**

No. The competitive-brief skill in Anthropic's product-management plugin advises being wary of "trend of the year" hype cycles. Its reasoning is that many trends that dominate industry conversation do not materially affect your customers for years. The check it recommends is to test the trend against your own customer data and ask whether your customers are requesting this or experiencing the change. Heavy coverage alone does not answer that question, and the skill classes trends backed only by media hype or conference buzz as noise.